A procurement agent verifies an invoice with a slow custom tool and then pays the supplier. The team used to rely on the order of events: verification blocked everything, so payment always came after it. They are about to let verification run in the background.

Async tools on the Claude API (available on models that support them) remove that ordering. Once the application answers the verification call with a running result, a `tool_result` with `"status": "running"`, the conversation continues. While the call runs, Claude can call a risky tool, such as a payment or a deploy, before an approval or check has passed.

The team must therefore enforce the check in its own code. Their payment handler should look up whether verification has actually passed for that invoice and refuse to pay if it hasn't.